**Why the Claude app is still in Slack after a disconnect**

An admin may find the Claude app still installed in a Slack workspace that is no longer connected to Claude Tag, with Claude's earlier posts still visible. This is the expected result when an Owner disconnects a workspace. The app and its installation credential are kept so that a workspace admin can pair the workspace again. The organization's bundles survive the disconnect too, and so do routines (scheduled or run-once tasks) that members created in one-to-one direct messages with Claude.